Everything looked healthy after a game studio moved its Claude Enterprise MCP tunnel, which exposes a build-status server, behind the office's HTTP forward proxy. The log showed `relay authenticated` lines with the right route names. Then the network team closed direct outbound access, and the tunnel lost its connection.

This pattern fits a tunnel client that never received the forward proxy's address. Such a client connects straight to Anthropic, so it passes the standard connection checks. It drops once the egress policy or the network team closes the direct route. The standard checks therefore don't show which path is in use.

The tunnel client's `doctor` command does show the path. Each of the two `relay.anthropic.com` hostnames needs a `path` line naming the forward proxy and an `auth` line starting with `OK`. Keep the direct route open until that check passes.